**Q: Claude Code says `Not logged in` when I test our LLM gateway. Does that mean I forgot to set the key?**

That's one of three possible causes, and the gateway log tells them apart:

- **The log is empty.** No credential reached the session, so no request left your machine. Re-run the `ANTHROPIC_BASE_URL` and credential exports in the shell you're testing from.
- **The gateway logged a `401` naming `x-api-key`.** It expects keys in that header. Set `ANTHROPIC_API_KEY` instead of `ANTHROPIC_AUTH_TOKEN`.
- **The `401` came from `api.anthropic.com` or your provider's endpoint.** Fix the provider credential, meaning the credential that the gateway holds and forwards upstream.

Only the first case is a missing key, so read the log before changing anything.